A Go service at a construction company reports Claude costs per building site. Site managers label their chats and sessions with a cost code, and the developer has been gluing bracketed query strings together by hand to select one code.

The SDK builds that URL itself. For the Usage and Cost Analytics API on Claude Platform (tag reports are in beta, header `analytics-usage-cost-2026-08-24`), the `tags` filter takes each key and its values nested under `claude_apps` to include chat and session tags. In JSON, the shape is:

```json
{"claude_apps": {"cost_code": ["CC-4410"]}}
```

In the Go and C# SDKs, the filter is `Tags` and the nested field is `ClaudeApps`. Java and PHP use `tags` with `claudeApps`. The `ant` CLI takes the filter through `--tags`. The SDK and the CLI also encode keys and values, so the manual URL-encoding code can go.